Cash balance and the investment policy statement (IPS) target for alternatives cannot come from a portfolio system that only runs reports and returns no holdings; such a system yields, at most, what the household is currently worth. A brief built on it shows those two items as "not available" and requests both in its "For the advisor" section. That handling is specified by the alts-brief skill within Anthropic's Claude for Financial Advisors plugin.